**Q: I assumed the deal-tracker skill in Anthropic's investment-banking plugin mainly produces a Markdown note for Slack. Is that the deliverable?**

The Markdown note is the optional part. The main output of the deal-tracker skill in anthropics/financial-services is an Excel workbook with four components: a pipeline overview that shows all deals at one row each, per-deal milestone tracker tabs, an action item master list, and a weekly review summary. A Markdown summary for email or Slack distribution can be added, and the skill labels it "Optional". Both formats are described in Output, the fifth and last step of the skill's workflow.